Field monitor, a Claude Managed Agents template for weekly briefs, instructs its agent to cluster posts by theme and not by source. Every cluster gets a one-paragraph synthesis, the 2-3 strongest sources, and a "so what" line saying whether the theme changes how a builder should work today or is lab-only. A separate list names the people whose posts drove the most discussion during the lookback window, the period being scanned.